# What an odd sequence of storage events tells you

Anthropic checks customer-owned storage buckets once a day and reports changes through two organization webhook events (beta, Claude API): `external_storage.failed` and `external_storage.recovered`. The bucket's `status.healthy` field records the outcome of the latest check that reached a result. This table pairs observations with explanations.

| Observation | Explanation |
| --- | --- |
| The failed event came long after the bucket broke. | The check is daily, so a lag of a day or more is possible. The event usually follows the failing check by about 15 minutes. |
| The bucket has failed for three days, and only one event came. | Later checks don't send `external_storage.failed` again while the failure continues. |
| Two failed events came in a row. | A recovered event between them can be missed. |
| A recovered event came with no failed event before it. | The failed event can be missed too. |
| `status.healthy` is `false`, and no failed event came. | The bucket might have failed before these event types were added to an endpoint. |
| No event and no email came, and `status.healthy` is `false`. | Buckets at several organizations, yours included, might have started failing on the same day. Both events and the emails can be missed then, and the field is usually `false`. |
| The bucket is fixed, and `status.healthy` is still `false`. | The field usually changes only when the next check passes. |

For the last row, get the bucket again about a day after `status.last_checked_at`, the time that check ran. If the field still reads `false`, go through the repair steps again and schedule another read. When `external_storage.recovered` is sent, it usually arrives within minutes of the next passing daily check. It might never arrive, so it shouldn't be the trigger for confirming a fix.